The request counter in a customer-support triage tool is running low. When Claude declines a ticket and the request is resent to a second model, the counter never records that second request. The developer registered the counter first and the resending component after it.

Ordering explains the gap. The Anthropic SDK's refusal-fallback middleware resends a `client.beta.messages` request to a fallback model after `stop_reason: "refusal"`. Middleware is code that runs around requests in registration order, each piece wrapping the next. The second request passes through only the middleware registered after the refusal-fallback middleware, so anything registered earlier doesn't run on it.

To count fallback requests, the developer registers the refusal-fallback middleware first and the counting middleware after it. In Python's `middleware=[first, second]`, the fallback takes the `first` position and the counter takes `second`. The same placement applies to logging or timing that should cover the resent request.